**Q: Can I run `docker compose up -d` straight away on a new machine for our Claude Enterprise MCP tunnel and sort out the token afterward?**

Starting the stack is the last step. Begin with the Docker Compose prerequisites, including the new host's IP allowlist entry and outbound connections. Then, on the added host:

1. Prepare the deployment directory and its `.env` file, with values from the first host (the one set up first).
2. Copy `docker-compose.yaml`, `config/`, `data/tls.crt` and `data/tls.key` from the first host.
3. Protect both TLS files with owner `65532` and mode `0600`, and delete any transfer copy.
4. Store a connect token in `data/connect-token`.
5. Run `docker compose up -d`.

Don't run setup or schedule renewal on this host.